**Picking your own second model after a Claude Sonnet 5.6 refusal**

Sending a refused request to a different model can happen on the server, through the beta server-side fallback feature on supporting platforms, or in the client, through the SDK middleware or your own retry code. Developers who list fallback models for Claude Sonnet 5.6 themselves have two to choose from, and the same pair applies to redeeming a fallback credit on a self-written retry. Those model IDs are `claude-sonnet-5` and `claude-sonnet-5-5`.